`no identity issued` is all an engineer gets when he logs into a cluster node and asks for a test token. He is connecting a video-captioning worker to the Claude API and suspects his registration is broken.

This message is the most common failure when verifying SPIFFE-based Workload Identity Federation. The SPIFFE Workload API attests the process that calls it, and an unattested host shell receives no identity. The place where `spire-agent api fetch jwt` runs therefore matters:

- With a Kubernetes registration entry, the command runs inside a pod that satisfies the entry's selectors and has the agent socket mounted, for example through `kubectl exec`.
- On VMs and bare metal, it runs as the user or process matching the entry's `unix:` selectors.

His worker is a pod, so he uses `kubectl exec` to enter it and fetches the JWT-SVID, the signed identity token, from there.